**`max_iterations`, skills and sandbox state limits in Claude Managed Agents**

`max_iterations` is the bound on iterations for an outcome in Claude Managed Agents, where an outcome gives a session a self-grading stop condition. It defaults to 3 and cannot exceed 20. Two further limits concern the session itself. A session can have up to 500 skills, and its sandbox state is kept for 30 days, counted from the time the sandbox was created.